**Q: I assumed that pointing Claude Desktop at the Claude API through a managed profile meant shipping an API key to every machine. Is there a way around that?**

A key is optional. A Claude Desktop managed profile can set `inferenceProvider` to `anthropic` and configure neither a static key nor a credential helper (an executable that fetches a short-lived credential at runtime). Users then sign in with Claude Console, and each person selects the Console organization that their usage is billed to.

Someone who already signed in with Claude Console keeps that sign-in, along with the organization they chose, until the app next asks them to sign in. If your profile also sets `forceLoginOrgUUID`, add the ID of each Console organization that you allow. Refusing other organizations also requires `enforceConsoleSignInOrgList`.